**Per-group server-managed settings for Claude Code**

*Q: We're on an Enterprise plan and use server-managed settings. If I give one group its own Claude Code configuration, can I write just the differences and let the rest inherit from the company-wide config?*

No, there's no inheritance. An Enterprise plan does let you give each group a configuration of its own in the admin console, but that configuration doesn't merge with the organization-wide one. Write it as a complete policy, with every setting and every plugin marketplace the group needs. Suppose the organization-wide configuration registers your marketplace in `extraKnownMarketplaces` and sets `disableSideloadFlags`. If the group should have those too, repeat both in the group's configuration alongside whatever is specific to it.